# The Zoom plugin's REST API preflight runbook

Anthropic's knowledge-work-plugins repository on GitHub contains a partner-built Zoom plugin, a Claude plugin for planning, building and debugging Zoom integrations. Among its files is `skills/rest-api/RUNBOOK.md`, titled "REST API 5-Minute Preflight Runbook". It is meant to be used before deep debugging, because it catches common Zoom REST API integration failures fast.

The runbook is clear about its own status. The standard entrypoint for an agent skill is `SKILL.md`. The runbook is a recommended operational convention and is not a required skill file.

Its checks come in a fixed order:

1. Auth flow and endpoint
2. Scope and account context
3. ID semantics
4. Pagination and rate limits
5. Webhook-driven workflows
6. Quick probes

A fast decision tree follows these six checks, and a list of common integration mixups closes the document.

The first check concerns OAuth. According to the runbook, an integration should choose the OAuth flow that matches its use case, and it names four candidates: S2S (server-to-server), User, PKCE and Device. Tokens are requested from `https://zoom.us/oauth/token`. Picking the wrong flow or pointing at the wrong token endpoint causes immediate auth failures.

The closing list of mixups deals with confusion between Zoom's integration surfaces. The REST API creates and manages Zoom resources, while the Meeting SDK and the Video SDK are separate surfaces. One consequence is spelled out as a warning: the REST API's `join_url` is a browser link, and it is not a join payload for the Meeting SDK.